A site reliability engineer redeploys the team's ticket bot. Minutes later a designer tries to halt a task begun before the deploy and is told the bot has no record of it.

That message is deliberate in the Linear × Claude Managed Agents bridge quickstart from anthropics/claude-quickstarts. To handle Stop, the bridge keeps a map from each Linear session to the Claude session working on it, and that map lives in memory. After a restart, runs started earlier are unknown, so Stop says exactly that and does not claim a stop that did not happen.

Replies are unaffected, because routing never depends on the map and still reads the session's `metadata`. For production, skill.md recommends keeping `linear_session_id → session.id` in Redis or a database.